**Q:** Sorry if this is basic, but glob, grep, edit and write all blur together for me. What does each built-in tool in Claude Managed Agents do?

**A:** Grouping them by job helps. These are the tools in the Claude Managed Agents (beta) toolset:

- **Finding things:** `glob` does fast file pattern matching with glob patterns, while `grep` searches text with regex patterns.
- **Working with files:** `read` reads a file from the sandbox filesystem, `write` writes a file to it, and `edit` performs string replacement in a file.
- **Running commands:** `bash` runs bash commands in a shell session.
- **Reaching the web:** `web_fetch` fetches content from a URL, and `web_search` searches the web for information.

The two web tools are not available on Amazon Bedrock.